**Briefing: What the dcf-model Skill Delivers**

*Subject.* The dcf-model skill belongs to the model-builder agent plugin in Anthropic's financial-services GitHub repository. It instructs Claude to produce a discounted cash flow (DCF) valuation as an Excel workbook named `[Ticker]_DCF_Model_[Date].xlsx`.

*Contents.* There are two sheets. The DCF sheet carries the complete model with Bear, Base and Bull cases. The WACC sheet calculates the weighted average cost of capital in four blocks: cost of equity, cost of debt, capital structure, and a final calculation giving the weight, cost and contribution of equity and debt. Cost of equity draws on the 10-year Treasury risk-free rate, 5-year monthly beta and the equity risk premium, while the debt block runs from credit rating and pre-tax cost through tax rate to after-tax cost.

*Sensitivity analysis.* Three 5x5 grids sit at the bottom of the DCF sheet, from row 87 onward: WACC vs Terminal Growth, Revenue Growth vs EBIT Margin, and Beta vs Risk-Free Rate. Together they require 75 formulas.

*Scenario switching.* A selector cell takes 1, 2 or 3. A consolidation column reads it with INDEX or OFFSET, as in `=INDEX(B10:D10, 1, $B$6)`, and projections reference that column in place of scattered nested IF formulas.

*Other features.* The workbook has color-coded cells, cell comments on all inputs and professional borders.

*Construction practices.* Claude is asked to complete each part of the model before starting the next, enter sample numbers to verify formulas, give similar calculations a consistent structure, comment unusual calculations, and add sum checks and balance checks where applicable.

*Status of the output.* The repository's README states that its agents draft analyst work product for review by a qualified professional and that nothing in it is investment advice.